**`date.today()` in a system prompt**

`date.today().strftime("%B %d %Y")` is the Python expression that the Claude Cookbook "Tool choice" notebook (published May 15, 2024) uses to insert the current date into a system prompt. It sits inside an f-string in the web search example, which calls Claude Haiku 5.5 through the Anthropic Python SDK with `tool_choice={"type": "auto"}`.

```python
from datetime import date

system_prompt = f"""
Answer as many questions as you can using your existing knowledge.
Only search the web for queries that you can not confidently answer.
Today's date is {date.today().strftime("%B %d %Y")}
If you think a user's question involves something in the future that hasn't happened yet, use the search tool.
"""
```